**Q: How do I make sure an API key I give a Managed Agents sandbox only ever gets sent to one service?**

Restrict it with `networking` on the credential. In Claude Managed Agents (beta), an `environment_variable` vault credential appears in the sandbox as a placeholder that is swapped for the real secret on outbound requests. The `allowed_hosts` array in `networking` controls which hosts that swap can happen for. Inside the credential's `auth` dict in the Python SDK:

```python
"networking": {
    "type": "limited",
    "allowed_hosts": ["api.notion.com"],
},
```

Use `"type": "limited"` with a specific list of hosts. The alternative, `"type": "unrestricted"`, is for callers that reach domains you can't enumerate in advance. Limiting domains is strongly recommended for security, because it prevents your key from ever being shared with unauthorized hosts.